# How to Find the Classic Zoom Scope for a Meeting API Call

The Zoom plugin for Claude (`partner-built/zoom-plugin` in `anthropics/knowledge-work-plugins`) includes a classic OAuth scopes reference, based on Zoom's developer docs, that lists each scope with its associated APIs. A scope is a named permission for an app. These steps work backward from a call to its scope.

1. **Check whether the call looks back at an earlier meeting.** List past meeting instances, Get past meeting details, Get past meeting participants, List past meetings' Q&A and List past meeting's poll results belong to `meeting:read` and `meeting:read:admin`.

2. **See whether it changes registrants, polls or surveys.** If so, it falls under `meeting:write` and `meeting:write:admin`. These scopes take in adding, deleting and batch-registering registrants, updating their status and updating registration questions. They also cover creating, updating, deleting and batch-creating polls, and updating or deleting a meeting survey.

3. **Ask whether it acts on a live meeting.** The same two write scopes are associated with Use in-meeting controls, updating or deleting a live meeting message, and adding or deleting a meeting app. Update a livestream, Update livestream status and Update participant Real-Time Media Streams (RTMS) app status are on those lists too.

4. **Treat SIP dialing separately.** Get a meeting SIP URI with passcode is associated with `meeting:write:sip_dialing` and `meeting:write:admin:sip_dialing`, both described as "Get CRC dial string with passcode".

5. **Use a token scope for local recording.** Get a meeting's join token for local recording is tied to two scopes. `meeting_token:read:local_recording` allows viewing one user's local recording meeting token information, and `meeting_token:read:admin:local_recording` allows it for an account's users.